**Scaffold density cap**

The scaffold density cap in the social studies reference of Anthropic's `k12-lesson-differentiation` skill limits embedded scaffolds to 1–2 per task, with the instruction "DO NOT EXCEED." An embedded scaffold is printed directly on the task, such as an organizer, sentence support or annotation prompt, and it counts toward the cap. Header-level features (a vocabulary box, sentence supports at the top of the worksheet) do not count. Neither do teacher-side tools, such as tiered texts available on request and conferring prompts.